**Development environment first, production second**

A development environment is where migrated Messages API code should be tested before production traffic switches to Claude Opus 5.6. That order holds for every starting model, Opus or Sonnet. To see possible problems ahead of the test, you can ask Claude to list them without editing anything:

```text
/claude-api list what breaks moving to claude-opus-5-6. Don’t edit code.
```